`cowork-plugin-customizer` is a skill in the Plugin Management plugin from the Claude marketplace. It customizes a Claude Code plugin for a specific organization's tools and workflows. Its description says to use it for requests such as "customize plugin", "set up plugin", "configure plugin", "tailor plugin" and "adjust plugin settings".